Echoing prior findings is the technique the Claude Cookbook scheduled repository reviewer uses to prove continuity. An agent that resumes its previous Claude Agent SDK session (in Python, `ClaudeAgentOptions(resume=...)`) remembers what it already found, and each run demonstrates this by repeating the previous run's findings in its reply. A broken resume then shows up in the log the moment it happens. The recipe's script prints `RESUME-LINK` on resumed runs and `RESUME-LINK-BROKEN` when the link breaks outright.